With `format=full` added to a metadata server request, the Google identity token that comes back includes the `email` claim, the readable address of the workload's service account. This matters for Workload Identity Federation (WIF), where a Google Cloud workload trades that token for a Claude API access token. Of the Google Cloud-side reasons for a failed exchange, a missing `email` claim is the most common.

```text
GET http://metadata.google.internal/computeMetadata/v1/instance/service-accounts/default/identity?audience=https://api.anthropic.com&format=full
Metadata-Flavor: Google
```